**Directory link and install link**

The directory link and the install link are the shareable URLs for the two kinds of Claude connector. A directory connector, an MCP server listed in Anthropic's directory, is distributed with its directory link. A custom connector, a server added by its URL, is distributed with an install link or by manual URL entry. A developer can place either link in their own documentation, behind a **Connect to Claude** button, or in an onboarding email.